**Q: I've always quoted materials plus labor. How does the proposal-builder skill want a price broken down?**

A: The pricing method in Anthropic's small-business plugin advises lines the customer recognizes as decisions, without itemizing down to fasteners. Its good example:

```
Equipment — 5 rooftop units, installed          USD 14,800
Electrical and controls                          USD 2,100
Roof access allowance, lower unit                  USD 900
Permit and inspection                              USD 850
```

It treats a plain materials-and-labor split as the bad version, because that only lets the customer say "too expensive." A single number likewise invites a single objection. Decision-level lines invite a conversation about scope instead: the customer can cut the access allowance or supply their own permit.